BYOC SIP trunks are listed in the Zoom Number Management API with GET `/number_management/sip_trunks`, and SIP groups with GET `/number_management/sip_groups`. For ported numbers, GET `/number_management/ported_numbers/orders` returns the list, while their details come from a path with an order ID:

```
GET /number_management/ported_numbers/orders/{orderId}
```

The Zoom plugin in `anthropics/knowledge-work-plugins` shows these four GET operations as the whole of the Setting tag.